**We export Claude Code usage metrics through OTEL, and my manager keeps asking for numbers per team and per repository. Is there a way to get that breakdown?**

Yes, through `OTEL_RESOURCE_ATTRIBUTES`. Claude Code 2.1.161, released June 2, 2026, began including the values from `OTEL_RESOURCE_ATTRIBUTES` as labels on metric datapoints. That lets you slice usage metrics by custom dimensions, and team and repo are typical examples. Put the dimensions you care about into `OTEL_RESOURCE_ATTRIBUTES`, and the datapoints carry them as labels you can group by. The labeling started with 2.1.161, so the machines reporting metrics need that version or later.